Send Events, `POST /anthropic/v1/sessions/{session_id}/events` in the Claude Platform's beta Bedrock API, does not wait for the sandbox when the session has an `s3_mount` or `s3_object` resource. The request still succeeds if the sandbox does not start. Messages that the session accepted are kept after such a failure, which means the client should not send them a second time.